The tool-calls-as-text artifact affects Claude Opus 5 only occasionally and arises with thinking disabled. The model writes the call into its user-facing text where it should have emitted a structured `tool_use` block. Three consequences matter. The call never runs. The turn still completes normally. And in an agentic loop, where the model works across many turns, the leaked text is kept in the conversation history, so later turns are affected too. It is most common on workloads that lean heavily on tools, search being one example.